**Q: For one of our users, the email in the SSO token differs from what Claude for Government displays. I thought the sign-in token always set the address. Which one wins?**

For a user managed by your directory through SCIM, the directory wins. SCIM is the protocol your identity provider uses to push users and groups, and Claude for Government keeps the displayed email address of those users in step with what the directory holds. The email carried in the sign-in token is ignored for them. To change the address shown for a directory-managed user, change it in your directory.